**If the client disconnects mid-stream, the Compliance API keeps whatever text had already streamed out, right? I planned to show the partial reply from a local Cowork session.**

There is no partial reply to show. When the client closes the connection or cancels the request before the response completes, the turn's response is not captured. The local session transcript (available to Claude Enterprise organizations) represents it as a message with `provenance.type` of `content_unavailable`, `provenance.reason` of `client_aborted`, and an empty `content` array. Output that had already streamed to the client is not included.

This reason applies only to assistant-role turns, so you won't see it on user messages. The message's `model` is `null`, as on any assistant message with `provenance` set.